**Review my draft? It's our answer to a Safety Case in Enterprise Frontier Safeguards (beta).**

```json
{
  "schema_version": "1",
  "case_id": "rvc_01Hq3Zt8KpWv5NcR2yLbXs7D",
  "submitted_at": "2026-11-25T16:02:10",
  "determination": "no_violation",
  "reviewer": "sam"
}
```

The draft has all four required fields of a response file (`schema_version`, `case_id`, `submitted_at` and `determination`), but it has three problems. First, `schema_version` must be the number `1`, and yours is a string. Second, `submitted_at` is the time you respond, in ISO 8601 with an offset, and yours has no offset. Third, `reviewer` isn't allowed: the only other fields a valid file can carry are `policy_categories` and `verdicts`. Here is the corrected version:

```json
{
  "schema_version": 1,
  "case_id": "rvc_01Hq3Zt8KpWv5NcR2yLbXs7D",
  "submitted_at": "2026-11-25T16:02:10Z",
  "determination": "no_violation"
}
```